**Q: The refused response I want to continue ends with an unanswered tool call and some stray newlines. How should I clean it up in Python?**

Do it in two steps, in this order: leave out tool calls that have no result, then trim the trailing whitespace. This applies to fallback credit (Messages API, beta `fallback-credit-2026-07-01`), which lets a retry on another Claude model continue a refused answer when `stop_details.fallback_has_prefill_claim` is `true`.

```python
def continuation(content):
    blocks = [block for block in content if block.type != "tool_use"]
    if blocks and blocks[-1].type == "text":
        blocks[-1] = blocks[-1].model_copy(update={"text": blocks[-1].text.rstrip()})
    return {"role": "assistant", "content": blocks}
```

Blocks of type `"tool_use"` are dropped first, and `rstrip()` touches the last remaining block only if it's `text`. Pass in the refused response's `content`, and add the result as the final item in `messages`.